Everything outbound except a general safety blocklist is reachable from a sandbox created with this Python `config` through the Claude Managed Agents (beta) API:

```python
config={"type": "cloud"}
```

No network setting is present, so the environment falls into `unrestricted` mode. Experience with the Claude Console can mislead here, because the form there starts at **Limited** with no further access allowed. To avoid relying on the API default, include the `networking` field and name the mode you want.